A Claude Code deep link placed in an incident runbook acts as a one-click entry point for the person doing triage. The link is a `claude-cli://` URL, and clicking it opens a Claude Code terminal session in the right repository with a prepared prompt already in the input box. One condition applies to where the runbook lives: the platform that renders it must allow custom URL schemes, or the link will not be clickable.